**Q: Our smoke test calls a Covered Model from a Legacy ZDR workspace and hits a data retention error, so I told my lead that Anthropic never granted our exemption. Was I right?**

Not necessarily. The data retention exemption, which the Enterprise Frontier Safeguards (EFS, in beta) application covers, lets an organization use supported Covered Models (models that require data retention) under Legacy zero data retention (Legacy ZDR). A missing exemption does cause that error, but so does calling a model that the exemption doesn't support, and the two cases fail in the same way. Before you draw a conclusion, confirm that the smoke test targets a supported Covered Model and that the Legacy ZDR workspace sits in an internal use organization. Under those conditions, success means that you have the exemption.